Lossy summaries, added latency from nested model loops, and specialists that each retain a separate prompt, context, owner team and set of evals are three problems that can survive the first stage of simplifying a multi-agent system. Anthropic lists them in "Building agents: When to fold subagents into your main agent loop" by Diane Sarkis as the failure modes that remain when subagents are not yet folded in and the main agent instead calls those subagents as tools.